Day one at a wholesale bakery did not go to plan. The developer wanted Claude to answer questions from an internal delivery-round server, chose to bring the company's own certificate authority (CA), and saw setup refuse it. A new CA is ready, and he wonders where in the instructions to resume.

For a first install of an MCP tunnel in Claude Enterprise, the place to return to after `the CA that you supply is not usable` is the certificate setup. Repeat its **Your own CA** part with the new CA. Use the Helm certificate setup or the Docker Compose certificate setup, whichever matches the deployment.

The new CA has to meet the requirement named in the rest of the error message. A tunnel holds two CAs at most, so if no install uses the refused CA, have an Owner revoke it before the new one is added.